# How much fits in a Claude Managed Agents agent

Before any session can run in Claude Managed Agents, an agent must exist: a stored, versioned configuration created with `agents.create()`. The smallest valid agent has two fields, `name` and `model`. The other seven (`system`, `tools`, `mcp_servers`, `skills`, `description`, `multiagent` and `metadata`) may be left out. Most of the fields have an upper bound, and the bounds fall into two groups.

**Text is measured in characters.** The `name` is a human-readable label of 1 to 256 characters, so an empty string does not qualify. The `description` may run to 2048 characters. The `system` prompt, which defines how the agent behaves, has by far the most room at 100K characters.

**Collections are measured in entries.**

| Field | Maximum | Further rule |
|---|---|---|
| `tools` | 256 | |
| `mcp_servers` | 20 | Names must be unique |
| `skills` | 500 | |
| `metadata` | 16 pairs | Keys up to 64 characters, values up to 512 |

These numbers shape where content goes. Consider an author holding 140K characters of house guidance on writing database migrations, reviewing code and formatting releases. The text exceeds the `system` limit, and `description` and `metadata` are far smaller still. The `skills` field is meant for material of this kind: it carries customized best-practices context, which is delivered with progressive disclosure. The author can keep the behavior-defining instructions in `system` and move the best-practices material into skills.

A 600-character note about who owns the agent makes a smaller example. It is too long for one `metadata` value, yet it fits comfortably in `description`.